For a university's course-advising bot, a Claude prompt builds a retrieval index from the catalog. The developer builds one index per prompt variant, runs the test questions repeatedly against each, and gets tight confidence intervals that don't overlap. She is ready to declare a winner.

Those intervals understate the noise. Each rep (one repeated run of the eval) reads the same index, so the reps and their intervals measure only the noise of scoring a fixed build. How much the index itself changes from one build to the next has been sampled once per variant. No gate, meaning no pass-or-fail check in the loop, can see that variance, and it can be the larger term.

The `/claude-api hillclimb` workflow handles this before round 1: rebuild the baseline index two or three times with the prompt unchanged, score each build the same way, and look at the spread.